A museum runs three Claude assistants: ticketing in Java, membership in Ruby and the gift shop in PHP. One engineer wants each to look up an exhibit by title and assumes a single JSON description can be pasted into all three.

The tool runner (beta), the SDK helper that executes tools for Claude automatically, obtains the input schema differently in each language. Java generates it from an annotated input class. Ruby converts an `Anthropic::BaseModel` input class into JSON schema. Only PHP, of these three, takes a hand-written schema array, inside the `definition` argument of `BetaRunnableTool`.

```java
@JsonClassDescription("Look up an exhibit")
static class FindExhibit {
    @JsonPropertyDescription("Exhibit title")
    public String title;
}
```

```ruby
class FindExhibitInput < Anthropic::BaseModel
  required :title, String, doc: "Exhibit title"
end
```

```php
$findExhibit = new BetaRunnableTool(
    definition: [
        'name' => 'find_exhibit',
        'description' => 'Look up an exhibit',
        'input_schema' => [
            'type' => 'object',
            'properties' => [
                'title' => ['type' => 'string', 'description' => 'Exhibit title'],
            ],
            'required' => ['title'],
        ],
    ],
    run: fn (array $input): string => json_encode(['gallery' => 'East Wing']),
);
```